Fiona practices maritime law and doubts that a collection of community-built tools will contain anything for her on the first day. She asks where the suggestions come from before she has added any sources herself. The legal-builder-hub plugin in Anthropic's anthropics/claude-for-legal repository watches one registry by default, a registry being a GitHub source of community legal skills. That registry is lpm-skills, at github.com/legalopsconsulting/lpm-skills.

It covers legal project management and is practice-area agnostic, so it isn't tied to a field such as litigation or commercial work. The plugin's starter packs draw on it for matter intake, scope control, matter planning and budget. If Fiona finds a registry closer to her specialty, she can add it with this command:

```
/legal-builder-hub:registry-browser
```